**Async & Concurrency checks in performance-optimization.md**

Anthropic's CLAUDE.md guide contains an example custom slash command for Claude Code, `performance-optimization.md`, which is a reusable prompt saved as markdown. Under its Async & Concurrency heading, the command gives Claude five issues to check, ranging from blocking I/O and synchronous file operations to how worker threads are used:

```markdown
### Async & Concurrency
- Blocking I/O operations that should be async
- Sequential operations that could run in parallel
- Missing Promise.all() or concurrent execution patterns
- Synchronous file operations
- Unoptimized worker thread usage
```